**I told Claude "I'm a biologist and my work focuses on cancer" and the sources it found weren't useful. I gave it my field, so what's missing?**

That sentence is the example of too little context in Claude Academy's AI Fluency for Scientists (beta) course. The trouble is the word "cancer." It might mean screening, drug discovery or bench research, and Claude has no way to tell which one describes you. As a result, it may not surface the information that would help you most.

Narrow it down by stating the question you study, the model system you use and your method. With those details, Claude can judge which sources are relevant to your work.